**How do I get the second page of project usage results?**

*I've been trying `page=2` against the Claude project analytics endpoint, like most APIs I've used. What am I supposed to send?*

Get Project Usage (`GET /v1/organizations/analytics/projects`) uses cursor-based pagination rather than page numbers. Every response has a top-level `next_page` field holding an opaque cursor. Send that string back in the `page` query parameter to fetch the following page, and stop when `next_page` is null, which means there are no more results. Page size is controlled by `limit`, which accepts 1 to 1000 and defaults to 100. Grouped responses paginate through `next_page` in the same way. The endpoint is open to Claude Enterprise organizations with an API key carrying the `read:analytics` scope.